**What results does the example query give in the Claude Academy RAG lesson? I'd like something to compare my run against.**

The retrieval-augmented generation (RAG) lesson in "Building with the Claude API" asks "What did the software engineering dept do last year?" and searches report.md, a fictional sample report, for the two most relevant chunks. The course's run returned:

- **Section 2: Software Engineering**, at a distance of 0.71, the closest match
- **The Methodology section**, at a distance of 0.72, the second closest

These numbers are cosine distances between the question's embedding and each chunk's embedding. Smaller distances indicate greater similarity, which is why Section 2 ranks as the most relevant to the query.